Does running on Java 8 guarantee that every Anthropic Java artifact will work? It satisfies the core Anthropic Java SDK, whose minimum is Java 8, but it does not settle the question for the client-side MCP helpers. Their required Java version is documented alongside the helpers themselves, apart from the core requirement. A team planning to add those helpers should compare that version with its JDK before adding `anthropic-java-mcp` to the build.